If events never reach a Zoom Contact Center iOS integration, the listener is the suspect. It may have been registered too late, or it may have detached unexpectedly. Those are the two causes given for the symptom "Events missing" in the fast decision tree of the Contact Center iOS 5-Minute Preflight Runbook, which ships with the partner-built Zoom plugin in Anthropic's anthropics/knowledge-work-plugins repository.